An Owner or Primary Owner who wants to leave a Claude Team or Enterprise organization needs a second Owner or Primary Owner to do the removal, since self-removal is blocked for those roles. Team plans have a further limit: cancelling the plan ends the ability to remove members in Organization settings > Members. Outside these cases, taking someone out means opening the menu button at the right of their entry on that page and selecting "Remove from team."